Before approving a new sales assistant, the engineering lead at a pet-food manufacturer asks what would actually run when someone types "Where did we sell the most?" The company has five regions and one SQL tool, `query_database`.

With programmatic tool calling on the Claude API, a supported model such as Claude Opus 5.6 writes code that calls the tool from a code execution container. A typical batch script looks like this:

```python
regions = ["West", "East", "Central", "North", "South"]
results = {}
for region in regions:
    rows = json.loads(await query_database({"sql": f"<sql for {region}>"}))
    results[region] = sum(row["revenue"] for row in rows)

top_region = max(results.items(), key=lambda item: item[1])
print(f"Top region: {top_region[0]} with ${top_region[1]:,} in revenue")
```

Each pass parses one region's JSON result and stores its revenue total in a dict. `max` then picks the largest total, and only the winning region and its revenue are printed. The request must include the code execution tool at `code_execution_20260120` or later, with that caller listed in the SQL tool's `allowed_callers`.